"Claude is a strong fit for the work that requires deep reasoning and cybersecurity judgment," says Victor Luo in an Anthropic case study. The work he has in mind includes figuring out why a phishing detection failed and converting the answer into a working improvement. Luo is a Machine Learning Engineer at Doppel, whose self-healing loop does that job. Claude Fable took over the loop in November; before then it used Claude Opus.